A civil engineer is covering a colleague's unrelated workload for a month. He wants Claude to set aside what it knows about his bridge projects for now, without losing any of it. Pause memory fits. In Settings > Your Claude (or Settings > Memory in the older layout), he clicks the **Generate memory from chats** toggle and chooses Pause memory.

Claude keeps its existing memory, including sensitive topics if he has that turned on, but it won't use memory or make new memories. Two consequences deserve attention. Conversations held while memory is paused aren't added later when he turns it back on. And when he unpauses, both his memory and sensitive topics memory will be on.